Claude Platform on AWS is the Anthropic-operated way to call Claude through an AWS account, and its endpoints match those of the first-party Claude API. A request differs in three respects:

- The base URL uses the hostname `aws-external-anthropic.{region}.api.aws`.
- The authentication method is the one AWS provides, either SigV4 signing or an API key.
- An `anthropic-workspace-id` header identifies the workspace that the request targets.

The endpoints themselves, such as the Messages API, stay as they are on the Claude API.